**Four properties of `computer_toolset_20260801`**

`computer_toolset_20260801` marked the computer use tool's exit from beta on the Claude API on August 19, 2026. Four properties defined it. Requests needed no beta header. Batch actions allowed several actions in one turn. `zoom` was enabled by default. Configuration was done per member of the toolset, through `configs`. The supported models at release were Claude Fable 5, Claude Mythos 5, Claude Opus 5, Claude Sonnet 5, and Claude Opus 4.8.